**Do streaming handlers and response parsers need a rewrite?**

No rewrite is needed when code moves from the Claude API to Claude Models on Google Cloud (Anthropic managed). Streaming behaves identically, responses match, request bodies are built the same way, and both `anthropic-version` and `anthropic-beta` keep their roles. Check one thing before sending large inputs: Messages requests and Token Counting requests face a smaller ceiling here, set by the offering's lower request size limit.